The Organization page of the Claude Console, located at `platform.claude.com/settings/organization`, displays your Anthropic organization ID. That ID is one of the prerequisites for using Workload Identity Federation (WIF) with GitHub Actions, the mechanism that lets a workflow swap its GitHub identity token for a short-lived Anthropic access token. In the workflow, the ID is the value of a job environment variable:

```yaml
env:
  ANTHROPIC_ORGANIZATION_ID: 00000000-0000-0000-0000-000000000000
```